**New eval cases from live failures**

A new eval case should come out of every live-traffic answer that the LLM judge marks incorrect. The LLM judge is the second model that scores Claude's production answers against a rubric of written rules. For each failure, write the expected answer, then add the case to the full suite, the complete set of test cases. Cases drawn from real failures keep the suite close to real use.